**Code review: remove the hand-written budget tags from the Claude Haiku 4.5 prompt**

This pull request adds two lines to the system prompt of an agent that reads chart images through tool calls on the Claude API:

```xml
<budget:token_budget>200000</budget:token_budget>
<system_warning>Token usage: 35000/200000; 165000 remaining</system_warning>
```

*Comment 1: delete the first line.* Claude Haiku 4.5 has context awareness, meaning it tracks how much of its context window (all the text it can reference while responding, including the response) is left. The API places the `budget:token_budget` tag in the system prompt of each request by itself, and developers never send it. Its value equals the window available to the request, 200k tokens on Claude Haiku 4.5.

*Comment 2: delete the second line too.* The `system_warning` tag is the capacity update that the API supplies after every tool call. It is also injected for you, and there is nothing to enable.

*Comment 3: the chart images are already counted.* The description worries that images escape the tally. They don't, because the budgets reported to the model include image tokens.

*Comment 4: note the model dependency.* Claude Sonnet 4.5 is the only other model that receives these tags, with the same 200k budget, and it is retired on Anthropic-operated platforms. If we switch to any other model, the tags stop. An explicit budget then comes from task budgets (beta) on a model that supports them.

*Comment 5: handle a full window.* On Claude 4.5 models and newer, a request is accepted even when input tokens plus `max_tokens` add up to more than the window. Generation that runs into the limit ends with `stop_reason: "model_context_window_exceeded"`, so the response handler needs a branch for that value.